**Claude Code blocked something I actually wanted, and later it started asking me for approval again even though I was in auto mode. What happened?**

Both are normal behavior for auto mode, the permission mode in which a classifier model checks actions in place of routine prompts.

To recover the blocked action, run `/permissions` and look under **Recently blocked**. Actions the classifier stopped are listed there, and approving one lets Claude retry it.

The prompts came back because of a limit on blocks. Once auto mode has blocked three actions in a row, or twenty in total, it pauses and returns to asking you. When the same routine action keeps getting stopped, describe it in `autoMode.allow` in `~/.claude/settings.json`, keeping `"$defaults"` in that list.